Rafael looks after forty automation scripts that launch Claude Code, many of which pass the `--advisor` flag. His lead wants the advisor tool switched off for a month. Rafael expects to edit every script and then revert them all.

No edits are needed. Setting the environment variable `CLAUDE_CODE_DISABLE_ADVISOR_TOOL` to `1` disables the advisor tool. Claude Code still accepts `--advisor`, but the flag does nothing, so the scripts run without errors.

```json
{
  "env": {
    "CLAUDE_CODE_DISABLE_ADVISOR_TOOL": "1"
  }
}
```

Two other things change while the variable is set. The `/advisor` command is unavailable, and Claude Code ignores any configured `advisorModel`. To restore the tool, Rafael removes the entry from the settings file, and the removal takes effect at the next launch of `claude`.